Task 1 (Company Research) of Anthropic's initiating-coverage skill, in the financial-services repository, lists six company-specific risks in its Risk Assessment step. They are execution risk (can management deliver?), customer concentration, key person dependency, product or technology obsolescence, geographic concentration, and integration risk if there has been recent M&A. The same step lists four industry/market risks: competitive intensity, regulatory changes, technology disruption, and market saturation.